**Q: We built our design systems at claude.ai/design. I figured they're stuck there and we'd have to rebuild them to use them in normal Claude chats. True?**

No rebuild is needed, because you can migrate them:

1. Open the "Design" tab at the bottom of the Claude sidebar.
2. Click "Migrate team design systems" in the banner.

Each design system becomes an artifact that Claude can use in any chat, including in Claude Code. Migrated design systems may need some cleanup, so each one shows a banner with "Let Claude clean it up." Click it and Claude tidies the design system's guide, tokens, and components. Design systems are in beta on Pro, Max, Team, and Enterprise plans, and they're off on Enterprise until an owner turns them on.